**The `jwks` field on a Microsoft Entra issuer record**

`jwks` on an Anthropic federation issuer is set to discovery mode for Microsoft Entra, because Entra publishes an OIDC discovery document at each tenant-specific issuer URL. An issuer for v2.0 tokens from Azure Kubernetes Service (AKS) pods looks like this:

```json
{
  "name": "azure-prod-tenant",
  "issuer_url": "https://login.microsoftonline.com/<TENANT_ID>/v2.0",
  "jwks": { "type": "discovery" },
  "max_jwt_lifetime_seconds": 7500
}
```

One record covers one tenant. Every additional Entra tenant federated with the Claude API needs an issuer record of its own.